**Who can see and change sign-in configuration**

A hospital supplier's network engineer, Hamid, needs to add a new office's addresses to the list allowed to reach Claude. His colleague Ruth only wants to check how single sign-on is set up. Neither is an Owner of their Claude Enterprise organization.

Both needs fall under the Identity & Access admin permission on a custom role's Permissions tab.

For Ruth, "Can view" shows SSO and SAML configuration, verified domains, domain memberships, the IP allowlist, session settings, group definitions, role definitions, and provisioning settings.

For Hamid, "Can manage" allows editing SSO, the IP allowlist, and session settings, managing domains, creating and editing groups and roles, and configuring provisioning. That level lets him edit his own role and expand his access, so it belongs with trusted security and IT administrators. Each person's role must be set to "Custom."